**Mapping a connections page to permissions**

A fitness-coaching app has a settings page where a gym adds, edits, removes, shelves and views the logins that its agent uses for outside services. The developer expects a family of credential-specific permissions.

Claude Models on Google Cloud (Anthropic managed) keeps such credentials in a vault, and the vault's Google Cloud IAM permissions govern them:

- Creating, changing or deleting a credential needs `vaults.update`, which also authorizes changing the vault with `POST /v1/vaults/{vault_id}`.
- Archiving a credential with `POST /v1/vaults/{vault_id}/credentials/{credential_id}/archive` needs `vaults.archive`, which also archives the vault itself.
- Reading a credential needs `vaults.get`.

The remove button is easy to misjudge: `DELETE /v1/vaults/{vault_id}/credentials/{credential_id}` falls under `vaults.update`, while `vaults.delete` applies to the whole vault. Both `roles/claude.user` and `roles/claude.admin` cover the entire page, whereas `roles/claude.viewer` covers only viewing. Secret fields are never returned.